**User Profiles in the Anthropic Ruby SDK**

User Profiles became generally available in the Anthropic Ruby SDK with version 1.81.0, released on 2026-10-20. Version 1.82.0, out the same day, added user profile enforcement events and organization webhook endpoints. Version 2.1.0 (2026-10-21) gave user profiles an enforcement status, enforcement actions and a filter. Version 2.7.0 (2026-11-09) added the `user_profile.program_status_updated` webhook event and accepted it on organization webhook endpoints.